How often does a production application need to create its Claude Managed Agents agent? Once. An agent persists after creation, carries a version and can serve many sessions, so code that handles requests has no reason to build another. The request handler reads an agent ID saved earlier and passes it to `sessions.create` (`client.beta.sessions.create` in TypeScript). The step that produced that ID runs during setup, never in the request path, and it is the `agents.create` call.